"How big can this get?" asks the engineer at a parcel locker network who wants to label Claude projects by locker site. There are about 40,000 sites and 30 label categories, and a reset routine sets and clears many labels on a project at once.

Project tags in the Claude Admin API (beta, header `ce-project-tags-2026-10-09`) have separate limits for each concern. An organization can have up to 64 active tag keys, so 30 categories fit. One tag key's list can have up to 250,000 active values, so 40,000 sites fit on a single list. One request to set tags, `POST /projects/{claude_project_id}/tags` under `https://api.anthropic.com/v1/organizations/apps`, can name up to 64 tag keys, and removals count toward that number. A reset that sets 10 keys and removes 14 names 24 of them. The project itself can hold no more than 16 tags after the request.